**Q: If AI review catches so much early on, whatever reaches deployment must be the easy leftovers, right?**

Anthropic Deputy CISO Jason Clinton says the opposite. In his July 21, 2026 article on securing Anthropic's AI-native software development lifecycle, he writes that fewer vulnerabilities reach the deploy stage, but those that survive are among the most subtle and difficult to catch.

He also sees AI helping here, because AI models are better at the multi-step, cross-component reasoning that can catch a greater percentage of these complex vulnerabilities. His example is Anthropic's disclosure in February that Claude discovered and helped to fix more than 500 high-severity vulnerabilities in open-source software (OSS). He does not name the model version involved.